**`session.ttl_hours` without `offline_access`**

`session.ttl_hours` sets how long the Claude apps gateway's bearer tokens live, and its default of `1` relies on silent refresh to be convenient. If the identity provider can't issue refresh tokens because `offline_access` is unavailable, no silent refresh happens. Raise the field to `8` or `12` in `gateway.yaml` so developers aren't sent back to the browser login every hour, keeping in mind that a shorter lifetime deprovisions faster.

```yaml
session:
  ttl_hours: 8
```